**Looking up Confluence Cloud users from an account ID**

With an `accountId` in hand, the choice of Confluence Cloud v1 endpoint depends on what is wanted. To learn which groups that person is in, pass the ID to the membership endpoint. To fetch several users in one call, join their IDs with commas and send them to the bulk endpoint. For a single user, the plain user endpoint is enough. Anthropic's confluence-api skill, in the claude-tag-plugins repository, gives the paths in that order as:

```
GET /rest/api/user/memberof
GET /rest/api/user/bulk
GET /rest/api/user
```